A game studio's localization agent should hand work only to a known translator agent or to copies of itself. Its bulk background jobs should use a glossary checker, fixed at version 2. A prompt line asking for this felt too loose.

In Claude Managed Agents (beta), the `multiagent` block can enforce it. Disabling `inline_agents` removes the unsaved agents defined on the spot, leaving those in each `predefined_agents` list:

```json
{
  "multiagent": {
    "type": "multiagent_20261001",
    "subagents": {
      "type": "enabled",
      "inline_agents": { "type": "disabled" },
      "predefined_agents": ["agent_01J8XkN5uT3vHpLqRfWdY2", { "type": "self" }]
    },
    "workflows": {
      "type": "enabled",
      "inline_agents": { "type": "disabled" },
      "predefined_agents": [
        { "type": "agent", "id": "agent_01Lm4cV8yQ2tNs7XbKdR5h", "version": 2 }
      ]
    }
  }
}
```

`subagents` covers direct delegation: the string is the translator's ID and `self` allows copies. `workflows` covers background programs running many agents and pins the checker's version. Amazon Bedrock does not offer this type.